`SPIFFE_ENDPOINT_SOCKET` takes this value in Kubernetes when an Anthropic SDK token provider (a function that fetches the JWT-SVID identity token) talks to the Idira Secure Workload Access (SWA) Agent:

```bash
export SPIFFE_ENDPOINT_SOCKET="unix:///tmp/swa-agent/public/api.sock"
```

For the path to exist, the application container needs `/tmp/swa-agent/public` mounted at the same path through a `hostPath` volume. Limit which processes can reach the socket, because fetching the JWT-SVID lets a process call the Claude API as the workload.